A package alert in the Claude Agent SDK email agent demo reports one of five statuses: "delivered", "out for delivery", "shipped", "label created" (checked in that order on the lowercased subject) or the fallback "updated". The carrier comes from the sender's domain and is `null` when nothing matches. In the Package Tracking Watcher listener, the status is worked out by `extractStatus(subject)` and the carrier by this TypeScript helper, `extractCarrier(from)`:

```typescript
function extractCarrier(from: string): string | null {
  if (from.includes("ups.com")) return "UPS";
  if (from.includes("fedex.com")) return "FedEx";
  if (from.includes("usps.com")) return "USPS";
  if (from.includes("amazon.com")) return "Amazon";
  return null;
}
```